**`/fork` and `/workflows` in VS Code**

`/fork` and `/workflows` are two commands that Claude Code 2.1.330 added to Claude Code in VS Code on November 20, 2026. `/fork` forks a conversation, and the fork is taken after the conversation's last reply. `/workflows` opens the agent map with running workflows.

```text
/fork
/workflows
```